A 400 response from a memory store endpoint in the Claude Managed Agents beta can come from sending one beta header too many. The API refuses a memory store request that includes `agent-memory-2026-07-22` together with the header used for agents and sessions. The fix is to keep the memory header and remove the other one, `managed-agents-2026-04-01`, from that request.